**Removing a Code Artifact and all of its versions for good**

When a Code Artifact has to be removed permanently, with all its versions included, the request is an HTTP `DELETE` sent to `/v1/compliance/apps/code/artifacts/{artifact_id}`. There is no undo for this destructive action, so the ID placed in the path should be the right one before the request goes out. In the Claude Compliance API, this operation is called Delete Code Artifact.